**Q: `diagnostics` is null in every response I get from the Claude API. So my prompt cache is fine, right?**

Not necessarily, because null has two meanings. The `diagnostics` field of a Messages API response holds request-level diagnostics, and it is `null` in either of these cases: the request did not supply `diagnostics` at all, or the request did supply it and no prompt-cache divergence was detected. If your requests never include `diagnostics`, a null value tells you nothing about the cache. Check the request first. Only when you sent `diagnostics` does a null response value mean that no divergence was detected. A non-null `diagnostics` object contains `cache_miss_reason`, which is where a cache miss gets explained.